Guests at a hotel chain ask a chat concierge for late checkout. The concierge calls a room availability tool, and a front desk manager then rules on the request. The app drops that bare ruling into a system message that follows the tool results. At shift change, it uses the same slot for a note from the outgoing manager.

The Claude Opus 5.6 migration checklist covers this pattern by name. An application that sends a decision or a handoff note in a system message after tool results should add an introductory line. The manager's ruling is a decision and the shift note is a handoff note, so the developer adds an introductory line in both cases.

The step isn't tied to a particular starting model. A Messages API app coming from Claude Opus 5.5, an earlier Opus model, or Claude Sonnet 5 or later makes the same change.